**Brief for the design team: screens affected by Claude login**

Our language-tutoring service is adding signing in with Claude, a beta login option whose behavior can change and which might not be suitable for production use. This brief says which screens we design and which belong to Claude.

**Goals to design toward.** People can sign up from inside Claude when they add a connector with a Verified listing, which brings in new users. Fewer should abandon sign-up, since they use their Claude account instead of creating another login. That one account works from our connector and from our app or website.

**The dialog box in Claude.** When a learner adds our connector, from its listing or from a suggestion in a chat, a dialog box in Claude offers **Continue with Claude**. Our connector's authorization server, which handles its login, signs the learner in with Claude and creates the account. The learner then returns to Claude with the connector connected.

**Marketing copy.** Do not promise that dialog box. It stays off for our listing until we ask Anthropic to turn it on, and some people never see it, including members of Claude Enterprise organizations and people on the Claude mobile apps.

**The login page.** Add a Claude sign-in button. Each click sends the learner to Claude, after which our app trades the returned code for an ID token (a signed statement of the learner's details) and finds or creates the account. One button therefore serves new and returning learners.

**A second way in.** Every account needs another login method. Some people in Claude Enterprise organizations can't sign in with Claude, including some who signed up that way earlier.